The Strand AI connector for Claude lets researchers upload de-identified whole-slide images and download prediction results for spatial proteomics. For both kinds of data, the bytes transfer directly between the client and storage that Strand AI manages. This direct route applies to the slides going in and to the results coming out.